Two Java services sit behind a fitness-coaching app, and both are started from the same shell profile with the same tracing variables exported. The workout planner honors them. The meal-suggestion service behaves as if they were not there. A look at the code shows that its Claude client comes from a helper that fills in the builder by hand.

An Anthropic Java SDK client reads the OpenTelemetry environment variables only when it is built with `fromEnv()`, and the helper never calls it. Either of these forms includes that call:

```java
var client = AnthropicOkHttpClient.fromEnv();

var builtClient = AnthropicOkHttpClient.builder().fromEnv().build();
```

One further check applies if the variables still seem ignored: the system properties `anthropic.openTelemetry`, `anthropic.openTelemetryTracesContentMode` and `anthropic.openTelemetryTracesMaxContentBytes` take precedence over the environment.